`https://claude.ai/api/mcp/auth_callback` is the OAuth callback URL of Claude's MCP client. The auth reference of the `build-mcp-server` skill, part of the mcp-server-dev plugin in Anthropic's claude-plugins-official GitHub repository, describes it as "single, all surfaces". One address therefore serves as the callback no matter which Claude surface the connection to the MCP server comes from.

```
https://claude.ai/api/mcp/auth_callback
```